The per-request payload of a Claude flow determines what an eval "input" is. Defining it means finding out what travels with the user's text in one request. Four kinds of extras are worth checking: attached files or images, user metadata or a profile, summarized memory of prior conversations, and a container image or workspace in which an agent runs.